**Q: Suppose one of our investigators discloses something that looks like a conflict. What happens next under the policy that Anthropic's clinical-trial-protocol skill writes?**

The sponsor reviews the financial disclosures first. If it identifies a potential conflict of interest (COI), it assesses whether that conflict could affect data integrity.

The skill, found in the anthropics/healthcare repository, then lists four mitigation strategies: increased monitoring, independent data verification, excluding the investigator from the study, and disclosing the COI to the Institutional Review Board (IRB) and in publications. Exclusion is one option among the four. The IRB has a role of its own, since it may review and approve, or it may require additional mitigation. This guidance belongs to Section 10.12, Conflict of Interest Policy.